# Code review: a malformed MCP `prompts/get` request

A contributor's Model Context Protocol (MCP) client targets specification version 2026-07-28 and produces this JSON-RPC message to fetch a prompt from a server:

```json
{
  "jsonrpc": "2.0",
  "method": "prompts/get",
  "params": {
    "name": "code_review",
    "arguments": { "code": ["def hello():", "    print('world')"] }
  }
}
```

**Comment 1: `id` is missing.** A `GetPromptRequest`, the message a client uses to get a prompt the server provides, consists of `jsonrpc: "2.0"`, an `id`, `method: "prompts/get"` and `params`. All four are required.

**Comment 2: `_meta` is missing.** In `GetPromptRequestParams`, `name` is only one of two required fields. The other is `_meta`, a `RequestMetaObject`. The fields that may be omitted are `arguments`, `inputResponses` and `requestState`, so leaving out the last two here is valid.

**Comment 3: the argument value has the wrong type.** `arguments` carries the values for templating the prompt and is declared as `{ [key: string]: string }`. An array does not fit that declaration, and neither would a number, a boolean or a nested object. Join the two lines into a single string.

The corrected request:

```json
{
  "jsonrpc": "2.0",
  "id": "get-prompt-example",
  "method": "prompts/get",
  "params": {
    "_meta": {
      "io.modelcontextprotocol/protocolVersion": "2026-07-28",
      "io.modelcontextprotocol/clientInfo": {
        "name": "ExampleClient",
        "version": "1.0.0"
      },
      "io.modelcontextprotocol/clientCapabilities": {}
    },
    "name": "code_review",
    "arguments": {
      "code": "def hello():\n    print('world')"
    }
  }
}
```

The added `_meta` block states the protocol version under `io.modelcontextprotocol/protocolVersion`, identifies the client as `ExampleClient` version `1.0.0` under `io.modelcontextprotocol/clientInfo`, and gives an empty object for `io.modelcontextprotocol/clientCapabilities`. The `name` field needed no change, since `code_review` is the name of the prompt or prompt template being requested.